Freeing an occupied backend port takes three actions: run `lsof -i :<backend_port>` to check it, run `pkill -f "node server"` to kill the process, and restart the server. That sequence answers the message "Port already in use". A different trio, namely existence checks, a log of the object before access and a look at async timing, answers "Cannot read property of undefined". Both remedies are given to an autonomous coding agent by `prompts/DEBUGGING_GUIDE.md` in anthropics/riv2025-long-horizon-coding-agent-demo, an AWS re:Invent 2025 demo repository that is no longer maintained.